**Q: When the Lead Follow-Up for GoHighLevel plugin sets a reminder, it ends up as a task on the contact in GoHighLevel, right?**

Right. The `set-follow-up-reminders` skill in MakeBox's Lead Follow-Up for GoHighLevel plugin adds each follow-up reminder as a task on a GoHighLevel contact. The task carries a clear title, a date and a time. The skill's description says to use it when someone wants the next follow-up planned, whether with a single lead or with several, or when someone wants to be sure that no lead is forgotten.